**Incident review: an afternoon of usage with no `team` value**

*Background.* The organization is on Claude Enterprise and labels claude.ai projects with project tags through the Admin API beta (`ce-project-tags-2026-10-09`). Each tag is a tag key, such as `team`, plus a value, such as `research`.

*What happened.* During a reorganization, an engineer removed the `team` tag from one project with the Python SDK and meant to assign the new team later. Setting a tag key to `null` (`None` in Python) is how a tag is removed:

```python
import anthropic

client = anthropic.Anthropic()

project_tags = client.beta.organization.apps.projects.tags.update(
    "claude_proj_01KGp4eZNug9ri4kE35RSppq",
    tags={"team": None},
)
```

The response listed the remaining tags. `cost_code` was intact, since an update touches only the tags that it names. People kept working in the project, and the new `team` value was set that evening.

*Detection.* Nobody noticed at first, because tag changes can take some hours to reach reports. The gap surfaced when an analyst opened the spend by project or tag page (`https://claude.ai/admin-settings/usage/projects`, under **Organization settings**) and grouped by `team`. That page's totals also include tags on chats and sessions.

*Impact.* Usage from the hours without a `team` value remains untagged in reports. Setting the tag again did not fill it in, and it won't later.

*Actions.*

- Change a tag by sending its new value in one `update` request. If the API refuses any tag in that request, nothing changes, so the old value stays in place.
- Before a real removal, check whether the tag key or the value is archived. If either one is, the tag can't be set again.